**Q: Which model does Claude's voice mode open with?**

It opens with whichever model you used most recently in text chat. If your last typed conversation was with Claude Sonnet, for example, voice mode starts on Sonnet. Anthropic described this behavior in its July 23, 2026 announcement of the beta update that added Claude Opus and Claude Sonnet to voice mode alongside Claude Haiku. The starting model isn't fixed for the whole conversation, because the model picker lets you switch to another one while you talk. Opus and Sonnet require a paid plan, and the Free plan's voice mode includes Claude Haiku.